**Decision guide: matching a ChatGPT Ads problem to a skill in OpenAI Ads Optimizer**

OpenAI Ads Optimizer, a Claude marketplace plugin by Automations.app, bundles 19 skills for ChatGPT Ads. They range over policy review, feeds, reporting, conversion measurement, budgets, creative, context hints and campaign planning. The cases below follow the descriptions that Automations.app gives for three of the skills.

**If the totals disagree, choose `attribution-reconciliation`.** An advertiser may see one figure in Ads Manager, another in analytics and a third in the CRM, the customer relationship management system. This skill explains the differences among those totals. It does so with matched definitions and with uncertainty taken into account.

**If a warning appears about delivery or bids, choose `bid-strategy-diagnostics`.** The skill assesses those warnings on the basis of confirmed campaign settings. It does not guess at algorithm behavior, so the settings of the campaign in question are the material to have ready.

**If the ad needs new wording, choose `ad-copy-variant-studio`.** It drafts variants of headlines and descriptions, written to be clear, for ChatGPT Ads. The drafts rest on claims about the product and the landing page, and those claims come from the user.

Each of the three skills starts from its own kind of input: totals from three systems for reconciliation, confirmed settings for diagnostics, and user-provided claims for copy.